**`engines["claude-code"]` in `plugin.json`**

`engines["claude-code"]` is a field in a Claude Code plugin's `plugin.json` file that states the range of Claude Code versions the plugin is meant for. Claude Code 2.1.323 (November 12, 2026) added it with two effects. Plugins outside their stated range are not installed, updated or loaded. Install and update also pick the newest version of the plugin that fits.

```
engines["claude-code"]
```